Custom keyboard shortcuts, custom color themes, and the notes Claude writes to itself across sessions have no project-scope files in Claude Code. They are kept globally in `~/.claude/` and stay uncommitted. Shortcuts go in `keybindings.json` and color themes go in `themes/*.json`. Claude's cross-session notes, known as auto memory, are stored in `projects/<project>/memory/`, which is a global-scope path even though it includes the project.